**Token chart jumped after adding API tracing to SDK tracing**

*We ran Anthropic SDK tracing alone for months and summed the client spans. Last week we enabled Claude API tracing too and added those spans to the sum. Numbers shot up. What did we break?*

You're now counting traced requests from both sides. The SDK's `anthropic.messages.create` span with kind `CLIENT` belongs in a token total only when its request has no API spans. Where API spans exist, drop the client span and count `anthropic.model_request`, `anthropic.compaction` and `anthropic.session.outcome_evaluation`.

For requests without API spans, sum these on the client span:

```text
gen_ai.usage.input_tokens
gen_ai.usage.output_tokens
anthropic.usage.compaction.input_tokens
anthropic.usage.compaction.output_tokens
```

The last two apply when the API compacted the request's context.